**Q: My plugin meets every rule I can find. That means Anthropic has to list it, and can't pull it unless I break something, correct?**

Neither part is correct. The Anthropic Software Directory Terms state that Anthropic has no obligation to include your plugin, or any submitted software, in any of its directories, repositories, surfaces, or similar offerings. Anthropic may also remove or refuse to display software or its content at any time, for any reason, without liability to you, and it can do so in some of those places or in all of them. Violating the terms is one possible reason. Others include user complaints, security concerns, and changes to Anthropic's Software Directory Policy, and that list is not exhaustive.